`storage_urls[0]` is the field in the QuickDesign CLI's output that carries an image's R2 URL once the storage upload has completed. When Claude shares a rendered image for user approval, the QuickDesign skill in anthropics/claude-plugins-community tells it to prefer R2, `library.quickdesign.io` or `ext.quickdesign.io` URLs over provider temp URLs such as `tempfile.aiquickdraw.com` or `fal.media`. The provider URL serves only as a fallback while the storage upload has not yet finished.